# Modeling a paused response in TypeScript

With Resumable Messages, a beta feature of Claude Platform (header `resumption-2026-10-08`), a response cut off at `max_tokens` or the server timeout splits its output over two fields. The types below are application types, written for this page, that capture the rules.

```typescript
type IncompleteType =
  | "incomplete_text"
  | "incomplete_thinking"
  | "incomplete_connector_text"
  | "incomplete_tool_use"
  | "incomplete_server_tool_use"
  | "incomplete_mcp_tool_use"
  | (string & {}); // new types can be added

interface PausedOutput {
  content: unknown[]; // complete blocks only; may be []
  incomplete_content: { type: IncompleteType }[]; // may be []
}
```

**Neither array is guaranteed to have items.** Only finished blocks go into `content`, so a stop during the very first block leaves it empty. For `incomplete_content`, an empty list has two possible explanations: the stop landed between blocks, or it landed inside a `redacted_thinking` block, for which no incomplete type exists.

**The union stays open.** Each name is `incomplete_` followed by the type of the interrupted block, and the set can grow, which is why the last member accepts any string.

**The two element types shouldn't be interchangeable.** An incomplete item shows the unfinished block from its start and is there for information. Resuming doesn't need it, and it must never be placed in `messages`. A separate type lets the compiler catch that mistake.

**Streaming fills the shape differently.** A stream never populates `incomplete_content`. It flags the unfinished block with `"incomplete": true` on `content_block_stop`. The SDK's streaming helpers react by moving that block out of `content` and into `incomplete_content`. A hand-written event parser has to exclude the block from `content` on its own.